**Is there a Zoom Events call that gives me a join token for a session?**

There is one. The Zoom Events API returns a ticket session join token by Event ID and Session ID through this endpoint:

```
GET /zoom_events/events/{eventId}/sessions/{sessionId}/join_token
```

Its operation ID is `getSessionJoinToken`, and it belongs to the Sessions tag even though its summary mentions a ticket. Fill in `{eventId}` and `{sessionId}` and prefix the path with the base URL `https://api.zoom.us/v2`. The Events reference in the partner-built Zoom plugin for Claude lists the call and advises checking the Zoom API Hub operation page for the exact scopes, since scope names are defined per operation.